Under the Model Context Protocol (MCP) Antitrust Policy, Project Meetings (project-related or sponsored meetings, conference calls and other forums) exclude talk of industry output and of bidding. Participants must not, in fact or appearance, discuss or exchange information about actual or projected changes in industry production, capacity or inventories. The same prohibition covers bids or intentions to bid for particular products, procedures for responding to bid invitations, and specific contractual arrangements.